Porting a debate prep app to an agent, a developer copies over the web tool definitions that she used in Messages API requests. They include `max_uses`, `citations` and `cache_control`, and she cannot find where those three belong in the new setup.

They have no counterpart there. On Claude Managed Agents (beta, header `managed-agents-2026-04-01`), `max_uses`, `citations` and `cache_control` are not available on the agent toolset, so they stay out of its `web_search` and `web_fetch` entries. Besides `enabled` and `permission_policy`, those entries accept these settings:

* `allowed_domains` or `blocked_domains`, on either tool, to limit which hosts it reaches
* `max_content_tokens`, on `web_fetch`, to cap the fetched page content placed in the context
* `user_location`, on `web_search`, to localize results

Her domain lists carry over under the same field names, provided each holds at most 64 ASCII domains and the `web_fetch` domains have no path.